The zero-setup fallback in the survey build prompt of Anthropic's Claude Code Migration Kit (`prompts/05-survey-build.md`) has the human run the build each round instead of using the preferred `scripts/build_daemon.sh`:

```
[build command] 2>&1 | tee migration/build-output-rN.txt
```

It yields the same numbered files under the same contract. The prompt reports that a run it calls Run 3 did this step with the human relaying every build by hand, and describes that as "fine for 2 rounds, not for 50."